Leila, who manages analytics for a ticketing site, wants Claude to look at data and never change or delete it. She searches Amplitude's key settings for a look-only switch and finds none.

An Amplitude key pair (a project API key plus a secret key) has no read-only option. The same pair can also call Amplitude's write and user-deletion endpoints. The limit is set in Claude Tag instead: for the Amplitude connector's API key route, Leila edits the credential, clears **All methods** under **Methods**, and selects `GET`, so the pair authenticates read requests only.

Read access is still broad. It covers everything those APIs return for the project, including raw event export and individual users' event streams. Leila should turn the connector on only in channels whose members may see that data.